**Minimal Python call to define an agent**

*Smallest sensible snippet for creating an agent in Claude Managed Agents? And what do I get back?*

An agent in Claude Managed Agents (beta) is the definition of a model, a system prompt and the available tools. With the Python SDK you create it through `client.beta.agents.create`:

```python
from anthropic import Anthropic

client = Anthropic()

agent = client.beta.agents.create(
    name="Coding Assistant",
    model="claude-opus-5-6",
    system="You are a helpful coding assistant. Write clean, well-documented code.",
    tools=[{"type": "agent_toolset_20260401"}],
)

print(f"Agent ID: {agent.id}, version: {agent.version}")
```

The returned object carries `agent.id` and `agent.version`. Keep the ID, because a session references the agent by it. The `agent_toolset_20260401` entry enables the prebuilt agent tools.